**Deciding which outside services Claude may contact**

A game studio uses Claude in its build channel. The lead developer wants Claude to check a server status site, and he wants it kept away from a file upload site. So far he has only a pinned message asking teammates not to request the wrong thing.

With the Claude Tag API (beta, Claude Enterprise organizations only), he can use domain entries. A domain entry names one or more hosts and either allows or blocks Claude's network requests to them. Entries are added to a Claude Tag Bundle, and they control which services Claude can reach.

He creates two entries on the same Bundle: one with the action `{"type": "allow"}` naming the status host, and one with `{"type": "block"}` naming the upload host. The Bundle must be attached to the build channel, or to its workspace, for the entries to apply there.